Sam works in business development and has received a long services contract in which the word "confidential" turns up on almost every page. He worries that an automated check will treat it as a simple secrecy agreement and miss the commercial terms.

The `/commercial-legal:review` skill in Anthropic's Commercial Counsel plugin decides how to route an agreement from its titles. Before reading the body, Claude is told to extract the main title, such as "Master Services Agreement", along with every exhibit, schedule, addendum and attachment title, such as "Exhibit A — Data Processing Addendum" or "Annex B — Service Level Agreement". Those titles are the routing signal. The skill warns against depending on body keywords alone, with the example that a 40-page MSA with "confidential" throughout is not an NDA.